**Can people bring their existing logins into the built-in browser so they don't have to sign in to everything again?**

In Claude Desktop on third-party (3P), version 20.12914.0 or later, an admin can allow cookie imports from Chrome, Edge, Brave, or Firefox, after which websites open in the built-in browser already signed in. The feature stays off until you set its key alongside the browser key:

```json
{
  "builtinBrowserEnabled": true,
  "builtinBrowserDataImportEnabled": true
}
```

Organizations managed from the Enterprise Admin Console can't use `builtinBrowserDataImportEnabled`. Before enabling it, consider that Claude can act on the imported websites as the signed-in user, within your site policy and the site safety check. On Windows, Firefox is the only browser whose cookies can be imported.